Reading and changing the plugins of a Claude Tag bundle both happen at one URL, /v1/organizations/claude_tag/bundles/{bundle_id}/plugins, and the HTTP verb decides which operation runs: GET reads and POST modifies. The Anthropic Python SDK returns the result of either request as a `BetaClaudeTagBundlePlugins`. The read is exposed as the beta method `plugins.retrieve(bundle_id)` and the write as `plugins.update(bundle_id, **params)`, both found under `client.beta.organization.claude_tag.bundles`, where `client` is the SDK client and `params` holds the request parameters.

```python
result = client.beta.organization.claude_tag.bundles.plugins.update(
    bundle_id, **params
)  # BetaClaudeTagBundlePlugins
```